**First time reading risk detection output on self-hosted Claude Managed Agents. How are the results laid out, and where should my eyes go first?**

Start at the top of the **Risk detection** page, because high risk comes first. Each row stands for one pairing of a risk and an agent. The rows appear after the check ends. Until then the page shows **Check running**, and a check can take several minutes, so a short wait is expected. To dig into a row, select the risk and then a session, which shows the finding, the evidence, and a recommended fix. If an error shows up on the page instead, use the risk detection troubleshooting guide.